**A rename that removes history**

A fitness-coaching company is rebranding, and a developer wants to change the label on the folder of workout-planning instructions that its agents use. It looks like a cosmetic edit, but `terraform plan` fails.

The folder is an `anthropic_skill` resource in the Anthropic Terraform provider. Editing its `display_name`, or the `name` in its `SKILL.md`, replaces the skill, and the replacement deletes every version it had. The `deletion_protection` argument, which defaults to `true`, makes a plan containing such a replacement fail.

If losing the versions is acceptable, turn protection off before making either change. The provider reads that setting from state, so it takes two applies:

1. Set `deletion_protection = false` on the skill and apply.
2. Change `display_name` or `name`, and apply again.

A new `name` also means renaming the top-level folder in each `file` block's `path`, since the two must match.